Volunteers at an animal shelter want adoption bios drafted from short notes, and the shelter's Ruby app will call Claude on Amazon Bedrock to write them. The lone developer would rather not manage AWS credentials or account-level permissions for such a small feature.

Bearer token authentication fits, because a single token stands in for AWS credentials on the `bedrock-runtime` endpoint. With Anthropic's Ruby SDK, pass the token as `api_key` and the region as `aws_region` to `Anthropic::BedrockClient.new`, then call `client.messages.create`.

```ruby
require "anthropic"

client = Anthropic::BedrockClient.new(
  api_key: "your-bearer-token",
  aws_region: "us-west-2"
)

message = client.messages.create(
  model: "us.anthropic.claude-opus-4-6-v1",
  max_tokens: 1024,
  messages: [{role: "user", content: "Write a bio for a shy tabby cat."}]
)
puts message.content.first.text
```

This model ID is Claude Opus 4.6. Models numbered 4.6 or lower can return a 400 error on Bedrock when sent API version `2026-10-21`, the latest SDK's default, so keep the SDK pinned to an earlier version.